**Ten groups of employment practice settings**

Company / who you are, jurisdictional footprint, risk posture, people, hiring review, termination review, handbook, investigation preferences, workflow and integrations make up the ten groups of an employment practice profile in Anthropic's Employment Counsel plugin. So that a user can see what is set before picking something to change, Claude is instructed to list these groups with a single-line summary of every current value. This map is a step of the `customize` skill, run as `/employment-legal:customize`, in the repository anthropics/claude-for-legal.